Two teammates on a used-car valuation site hit `400` errors the same afternoon, each with a different ending. They run self-hosted Claude Managed Agents, where the server's `web_tools` settings govern agents' web tools.

The first message finishes with `web_search is turned off`. A phrase like that means web tools are disabled on the server. The teammate can turn on web tools, or, because his agent only formats listings, keep the tool out of use by putting this in the agent's entry for that tool:

```json
"enabled": false
```

The second message names an auction domain that isn't allowed. A named domain, or a maximum content size, signals that the agent goes beyond the server's limits on what agents can read. That agent needs updating so that it stays inside those limits.